`thinking` blocks in Claude Messages API responses can carry `""` as their text alongside a `signature` value. Emptiness is no reason to discard one: during tool use the block is required. Return it in the `assistant` message of the next request, next to the `tool_use` block that records Claude's tool call.

```json
{
  "role": "assistant",
  "content": [
    { "type": "thinking", "thinking": "", "signature": "EosnCkYICxIMMb3L" },
    {
      "type": "tool_use",
      "id": "toolu_01T1x1fJ34qAmk2tNTrN7Up6",
      "name": "get_weather",
      "input": { "city": "San Francisco" }
    }
  ]
}
```